Recovering a dropped Zoom RTMS WebSocket takes code that the developer writes, because RTMS will not reconnect by itself. The pattern shown in the partner-built Zoom plugin listens with `ws.on('close', ...)`, schedules `reconnect()` through `setTimeout` once `retryDelay` has passed, and lengthens the wait for the next attempt:

```javascript
setTimeout(() => {
  reconnect();
}, retryDelay);

retryDelay = Math.min(retryDelay * 2, 30000);
```

Each close doubles the delay until it reaches the 30-second ceiling. The plugin's RTMS connection architecture guide names this technique exponential backoff.